**Which Claude plugin provides `get_brand` and `brand_search`?**

Six tools appear together on one Claude marketplace listing: `get_brand`, `get_brand_context`, `get_asset_base64`, `brand_search`, `build_logo_urls`, and `enrich_transaction`. They make up the tool list of a plugin whose stated purpose is to make everything Claude creates look and sound on-brand. All six come from the Brandfetch plugin, found at claude.com/marketplace/plugins/brandfetch.